**The Switch and restart prompt on admin console devices**

**Switch and restart** is the Claude Desktop prompt that offers to move a user into an organization that uses the Enterprise Admin Console. To keep users from dismissing it on a device whose managed profile sets only app-behavior keys, leave the profile unchanged and require users to switch, using the **Require this organization in Claude Desktop** switch. Don't use `deploymentMode` (`3p` or `1p`) or `disableDeploymentModeChooser` (`true`) for this, since they make the device stop using the admin console.